`CREATE`, `INSERT`, `UPDATE`, `DELETE` and `MERGE`, together with `OPTIMIZE`, `VACUUM` and time-travel, make up what Oracle's marketplace listing calls the lifecycle of its Spark/Delta lakehouse. Running these operations from Claude Code, in natural language, is one of the jobs of Oracle's 37-skill plugin for Oracle AI Data Platform (AIDP), which is named the Oracle AI Data Platform Workbench Engineer Agent.